A credential confined to a single workspace can be obtained in several ways on the Claude API. An ordinary `ant auth login` provides one, and so does a federation profile carrying `workspace:developer`. A workspace-scoped API key works too, as does an unscoped, non-admin API key paired with `workspace_id` from provider version 0.2.0. In the beta `anthropics/anthropic` Terraform provider, this is the type of credential required for agents, environments, vaults and the other Managed Agents resources.